**The multi-platform integration example**

Multi-platform integration is the example Anthropic uses to illustrate agent specialization in "Building multi-agent systems: When and how to use them" (January 23, 2026). The system must work across CRM (customer relationship management), marketing automation and messaging platforms, and each platform has 10-15 relevant API endpoints. A single agent with 40+ tools often struggles to select correctly and confuses similar operations across platforms. According to the article, splitting into specialized agents with focused toolsets and tailored prompts resolves those selection errors.